Choosing whether a token cap resets by hours or monthly became possible in Claude Desktop v20.24353.0 (2027-01-05): the JSON path is `tokenLimits.windowPeriod` and the MDM key for plist or registry deployment is `inferenceTokenWindowPeriod`. That release also let administrators set a default model (`models.defaultModel`, MDM key `defaultModel`) and a usage request link (`appearance.usageLimitRequestUrl`, MDM key `usageLimitRequestUrl`). An internal help contact with a `name` and an `email` goes in `appearance.helpContact`, which is `organizationHelpContact` in MDM.

```json
{
  "tokenLimits": {
    "windowPeriod": "monthly"
  }
}
```